A project manager planning a trial's calendar gets two different answers to "how long does it last?" The statistician counts through the final analysis, while the clinic staff count the visits of a single patient. Both figures have a place in the NIH/FDA clinical trial protocol template, bundled with Anthropic's clinical-trial-protocol skill in the anthropics/healthcare repository.

Its Synopsis, Section 1.1, has two separate fields. Study Duration is the estimated time, in months, from when the study opens to enrollment until completion of data analyses. The clock runs past the last visit until the analyses are complete.

Participant Duration is the time, for example in months, that each individual participant needs to complete all participant visits. The manager enters the statistician's estimate, counted from the opening of enrollment, under Study Duration and the clinic's figure under Participant Duration.